**When can ordinary users expect to get the new MCP Inspector, and is it only the browser version at first?**

The Inspector V2 Working Group, the Model Context Protocol community group building the redesigned Inspector, targets the end of Q2 for publishing it and making it generally available. That criterion in its charter covers the whole new Inspector family, meaning Web, CLI and TUI together: the browser-based inspector, the command-line interface and the terminal UI. All three share Inspector Core, a common architecture for MCP and protocol interfaces. Treat the date as a charter goal. The move of Inspector Core to MCP TypeScript SDK V2 is a later milestone, aimed at the end of Q3.